# How to Find Your Way Between Sessions in Claude Code's VS Code Extension

These steps describe the VS Code extension of Anthropic's Claude Code as changed in version 2.1.336. A session is one conversation with Claude, shown in its own tab.

**To go back to what you were doing,** click the Claude button or the status bar item. Either one returns you to your last session tab. Before 2.1.336 they opened another empty tab.

**To begin a new session,** press the Claude button while you are on a Claude tab. In that position the button starts a fresh session.

**To bring back an archived local session,** send a message in it. Sending the message returns the session to the session list.

**To look up a command,** type:

```
/help
```

In the interface that the changelog calls the "new look", this opens the Slash commands dialog, where every command is accompanied by a statement of what it does. To see skills at the top of the list, use:

```
/skills
```

**Before signing in to an Enterprise Admin Console organization,** check whether background tasks are running in your open chats. Since 2.1.336, those chats restart after the sign-in without waiting for such tasks. Afterward, read the notice that appears, because it names the tasks that were stopped.